To save money, Leila flips Claude Code's speed toggle on for hard questions and off for easy ones, many times within one long refactoring conversation. Her spend comes out higher than she expected.

The toggle is fast mode (`/fast`), and switching it has its own cost. The first time you enable it in a conversation, everything in the conversation so far is billed as a cache write, the charge for storing that content in the cache, at fast mode pricing. A conversation that has barely begun makes that charge smallest. Every later switch bills part or all of the conversation again, because fast mode and standard speed keep separate caches.

Leila gets better cost efficiency by deciding up front. If the work calls for speed, she runs `/fast` at the start of the session and avoids flipping it mid-conversation.